Client authentication is the credential that a Claude Platform OAuth app (beta) presents when it unlinks a linked-billing customer through `auth.claude.com`. One form of it is a client assertion, a JWT issued for the app's **Expected audience**. Reading the usage of linked customers from a back end is a separate task with a separate requirement: it takes an Admin API credential.